`response.Content` holds the content blocks of a `Create<T>()` response in the Claude C# SDK, and each text block among them is parsed back into `T`, the type that defines the structured outputs schema for Claude's JSON. Project the blocks with `Parsed()`, filter with `OfType<ContactInfo>()`, and take `FirstOrDefault()`. The pattern `is { } contact` skips the branch when no parsed value exists.

```csharp
// response came from client.Messages.Create<ContactInfo>(...)
if (response.Content.Select(block => block.Parsed()).OfType<ContactInfo>().FirstOrDefault() is { } contact)
{
    Console.WriteLine(contact);
}
```